An esports league counts configuration edits per Slack channel for a monthly chart. One channel's total looks doubled, although its manager only changed when Claude should respond, a few times.

The chart counts entries in `updated_fields` of the Claude Tag event `ccr_agent_updated` in the Activity Feed. The `reply_mode` setting is the one that maps to two names: every change to it lists both `self_sleep` and `wake_level`. The name `reply_mode` itself isn't what the feed uses. Collapse the pair before counting, as in this Python helper:

```python
def normalize(updated_fields):
    names = set(updated_fields)
    if {"self_sleep", "wake_level"} <= names:
        names -= {"self_sleep", "wake_level"}
        names.add("reply_mode")
    return names
```

Since both names appear on each change, their presence identifies the setting but not the mode selected. The Claude Tag API is a beta feature for Claude Enterprise organizations only.